`members.add` and `members.list`, found under `client.organization.workspaces` in the Python SDK, grant and display user access to a workspace through the Claude Admin API. Each starts with the workspace ID. `add` also needs `user_id` and `workspace_role`, and those two fields appear on every member that `list` returns. In a Claude Console organization, adding a member uses an access token from `ANTHROPIC_AUTH_TOKEN` with `ANTHROPIC_API_KEY` unset.

```python
client = anthropic.Anthropic()

member = client.organization.workspaces.members.add(
    "wrkspc_01JwQvzr7rXLA5AGx3HKfFUJ",
    user_id="user_01WxYzAbCdEfGhJkMnPqRsTu",
    workspace_role="workspace_developer",
)
```